Five minutes is the wait before repeating a sign-out for a lost or stolen device in Claude Enterprise. Two situations call for the repeat: a sign-in that followed the first request, visible in the audit log export or Activity Feed, or a person who was signing in to an app such as Claude Code. Sessions the member opened in the meantime end too, so tell them first. Resend the beta Admin API request `POST /v1/organizations/users/{user_id}/sign_out`, or, if that isn't possible, use the **Sign out everywhere** action again.